**A skill that stopped being chosen after more were added**

Tomasz administers a support team's Claude Code setup and has installed plugin after plugin over several months. A ticket-triage skill that Claude used to pick up from ordinary requests is now ignored, although nobody edited it and its slash command still runs.

Description truncation is one possible cause. When many skills are installed, Claude Code shortens skill descriptions so that they fit the skill listing's character budget. The shortening can strip the keywords Claude needs to match a request to a skill, so the words that tied this skill to triage requests may have been cut.

Truncation is the third cause to check when a skill works by command but Claude never invokes it. Tomasz first rules out `disable-model-invocation: true` in the skill, then a description that doesn't match how people ask.